**Q: I figured the Compliance API only logs signed-in people. If somebody opens a shared Claude chat without logging in, that's invisible to us, right?**

No, those views are covered too. The `claude_chat_snapshot_viewed` activity, returned by `GET /v1/compliance/activities`, records that a user viewed a chat snapshot, and it applies to authenticated views as well as public, unauthenticated ones.

Every such record has `claude_chat_snapshot_id`, which identifies the snapshot that was opened. The conversation's ID in `claude_chat_id` is optional and can be null, so group or count views by snapshot ID instead. To list them:

```
GET /v1/compliance/activities?activity_types[]=claude_chat_snapshot_viewed
```